Reconciling invoices at a textbook publisher, an engineer finds that index-building jobs keep pausing at their $40.00 limit while the bill for each one is smaller. The publisher has negotiated discounts, and the engineer suspects that jobs are being cut off early by mistake.

Claude Managed Agents is working as designed here. A session budget caps list cost, meaning the session's consumption priced at public list rates, and not the customer's contracted price. The session pauses with `stop_reason: budget_reached` when the list-price total reaches `max_list_cost`, whatever discount applies, and billed spend may be lower than that figure.

The engineer should therefore express limits in list-price terms: `"4000"` (cents) allows $40.00 of list cost. If an index needs more work, raising the cap above the session's reported `usage.list_cost` resumes it automatically.